**Spreadsheet error values in a DCF model**

A discounted cash flow (DCF) model built in a spreadsheet can return error values in place of numbers. Anthropic's GitHub repository anthropics/financial-services covers this in the DCF Model Troubleshooting Guide, the file TROUBLESHOOTING.md in the dcf-model skill of the model-builder agent plugin. The guide is meant to be read in three situations: when recalc.py shows errors, when valuation results seem unreasonable, or when the case selector is not working properly. Under the heading "Model Returns Error Values", it treats three error codes.

The first is #REF!. The guide says this error is usually caused by formulas that point at the wrong rows after headers were inserted. It offers two remedies, which are to rebuild with correct row references or to start over following layout planning. It also gives a preventive rule: fix the position of every row before any formula is written.

The second is #DIV/0!, which the guide traces to division by zero or to empty cells. The remedy is an IF statement that handles a zero divisor:

```
=IF([Divisor]=0,0,[Numerator]/[Divisor])
```

With this pattern the cell shows 0 when the divisor is zero, and otherwise it shows the quotient.

The third is #VALUE!, which the guide attributes to a wrong data type in a calculation, meaning text where a number is expected. Its solution is to confirm that all inputs are formatted as numbers.

Of the three codes, only #REF! comes with a stated prevention step in the guide. The entries for #DIV/0! and #VALUE! each give a cause and a solution.